To have citations verified against a current database, a user of the ai-governance-legal plugin (anthropics/claude-for-legal) has to connect a research tool; otherwise each citation comes back flagged as unverified. Claude Code users do this by authorizing when a skill prompts them, and Cowork users go to Settings → Connectors. Doing it ahead of the first use case triage is the advice given by the plugin's cold-start-interview skill.